Programmatic tool calling carries two data handling statuses on Claude Platform, and both read "Not eligible": one for zero data retention (ZDR) and one for HIPAA. The feature lets Claude write code that invokes your tools inside a code execution container, without a model round trip for every call. Both statuses attach to requests sent to `/v1/messages` that use the `code_execution` tool. That tool is a prerequisite for the feature, at version `code_execution_20260120` or later.